`dream_id` and `workspace_id` are the identifying fields on the Dream activities of the Claude Compliance API feed (`GET /v1/compliance/activities`): `platform_dream_created`, `platform_dream_cancelled` and `platform_dream_archived`. A Dream is an asynchronous memory-consolidation job. `dream_id` is its tagged ID, for example "drm_01HX...". `workspace_id` is optional and may be null; it gives the tagged ID of the workspace the dream belongs to, for example "wrkspc_01HX...". With organization-scoped credentials, `workspace_id` is the organization's default workspace.